**The coordinator's part in orchestration (Claude Managed Agents, beta)**

The coordinator is the agent in a multiagent session that hands tasks to subagents, and it handles orchestration itself. It receives delegation tools automatically and chooses when to call them. Nothing is left for the developer to write in the way of orchestration code. On the client side the pattern matches any other session: the application creates one session and reads one stream.